**Is my chat visible when I share an artifact?**

*Question:* I went back and forth with Claude for ages while building this quiz, with lots of messy half-ideas. If I share the artifact, will my colleagues be able to read that whole chat?

*Answer:* They won't. People you share a Claude artifact with see the artifact itself and its comments, but not your conversation with Claude. Your half-formed requests in the chat stay out of view, while comments left on the page are visible to them. What sits inside the artifact still deserves a look before sharing: anyone who can open it can see data that Claude copied into it from your connected tools, so check for that and review any saved entries.